**Q: Why did `requests` turn null after I broke our Claude Enterprise cost report down by cost component?**

In `GET /v1/organizations/analytics/cost_report`, `requests` is the number of API requests in a row's scope, and that count has no per-component attribution. It is null whenever `group_by` includes `cost_type` or `token_type`, so read it from the ungrouped response instead.

One exception affects what the number means. For sandbox or code-execution events, `requests` counts execution spans rather than HTTP requests, and those rows surface with `product: null`.

The endpoint is one of the legacy reports for organizations on a Claude Enterprise plan and requires an API key with the `read:analytics` scope. New integrations should use `GET /v1/organizations/analytics/cost`.